Customers of a no-code workflow builder reach the Claude API through the builder's connector. It validates options against a strict schema, trims response fields, and silently retries certain failures with Claude's reasoning removed.

Under preserved thinking, a replayed `thinking` block must follow an unchanged conversation, so whatever a library, proxy or gateway rewrites is an edit its users cannot see or fix. The connector should change in three ways:

- Forward the caller's `anthropic-beta` values and `thinking.block_binding` unchanged. A schema that rejects unknown keys stops a caller from choosing `"drop_block"`.
- Return `input_transformations`, the response field that reports dropped blocks, to the caller.
- Stop hiding the 400. Code that catches it, strips thinking and retries on the caller's behalf should log that it did.